A developer building a contract-drafting tool on Claude reviews the encryption key for a customer's own Amazon S3 bucket. Several Anthropic roles hold `kms:Decrypt`, and he asks whether they could call KMS directly with that key.

In the Enterprise Frontier Safeguards (EFS) CloudFormation template, the KMS grants of the ingest, read and maintenance roles each carry the same condition:

```yaml
Resource: {"Fn::GetAtt": [RetentionKey, Arn]}
Condition:
  StringEquals:
    kms:ViaService: {"Fn::Sub": "s3.${AWS::Region}.${AWS::URLSuffix}"}
```

`RetentionKey` is the KMS key that encrypts the bucket. Because `kms:ViaService` must equal the S3 service name for the stack's region, these three roles can use the key only through S3. The statement names reflect it: `EncryptThroughS3` gives ingest `kms:GenerateDataKey` and `kms:Decrypt`, `DecryptThroughS3` gives read `kms:Decrypt`, and `EncryptAndDecryptThroughS3` gives maintenance both actions. He needs no further change, and the roles and key policy should stay unedited after deployment.